Managed settings files are not delivered to Claude Code cloud sessions in Anthropic-hosted environments, but there is one kind of cloud session that does read such a file. When the session runs on the organization's own compute, it picks up the managed settings file contained in the runner image. Whether the file's contents, such as an `availableModels` model allowlist, actually apply depends on how Claude Code combines managed sources. This arrangement, in which the organization routes cloud sessions to its own machines, is called a self-hosted environment.